To see how much spend falls under a given charge code or client-matter number, an eligible Claude Enterprise organization can look in organization settings or retrieve the figures through the API. What appears is most of the spend of tagged projects, chats, and sessions, grouped by the tag applied to them. The feature behind this by-tag view of Claude spend is Project tags.